**I'm new to buying software for a team and need to budget for Claude Code. How do the Teams and Enterprise plans charge us?**

The two plans are priced in different ways. Claude for Teams is a per-seat subscription, and pay-as-you-go billing (often shortened to PAYG) is also available with it. The seat rates are listed on the pricing page at claude.com/pricing.

For Claude for Enterprise, you contact Anthropic's sales team and arrange the pricing with them. On either plan, billing is centralized, and the single subscription covers both Claude Code and Claude on the web for your team members.